To save travelers some back-and-forth, a travel agency's developer made his trip-planning tool send six separate prompts at once: flights, hotel, car, meals, seats, and luggage. In chat with Claude, some of those prompts come back cancelled, and at times the whole response is rejected.

These prompts are MCP elicitation requests, the forms or links that a remote MCP server sends during a tool call inside an `input_required` result. In a Claude chat conversation, on specification version 2026-07-28, a server should keep to four requests in one result. With more than four, Claude can cancel the extra requests or reject the result.

He has two ways to fit. He can merge topics into fewer forms, each keeping to 64 fields, or he can send four requests now and two in a later result. Either way, the tool call should keep to 10 requests in total.